An architect planning an inventory forecasting agent wants two things: sandboxes that the company hosts itself, and an agent that remembers what it learned about suppliers in earlier runs. The company is weighing access through AWS or Google Cloud. In Claude Managed Agents, remembering across runs is the job of memory stores (public beta), workspace-scoped collections of small text documents attached through a session's `resources[]` array.

The platform choice matters for this design. Memory stores are not available on self-hosted environments on Claude Platform on AWS, or on self-hosted environments on Claude Models on Google Cloud (Anthropic managed). Pairing a `self_hosted` environment with a `memory_store` resource is therefore not an option on either one. Where self-hosted memory is available, the SDK's `EnvironmentWorker` keeps a synced local copy at `/mnt/memory/<store-name>/`.